The thesis-tracker skill in Anthropic's anthropics/financial-services repository gives Claude two instructions that reach beyond a single thesis update. If the user manages multiple positions, Claude is to offer a full portfolio thesis review. The skill also tells Claude to store thesis data in a structured format, so that the data can be referenced across sessions.